**Q: My MCP tool returns a list directly. What do I need to add for older clients?**

Add a text copy of the result. SEP-2106, the Model Context Protocol (MCP) proposal created on 2026-01-06, requires that servers using array or primitive `structuredContent` MUST also emit a `TextContent` block containing the serialized JSON. `structuredContent` is the tool's machine-readable result, and a `TextContent` block is an entry with `"type": "text"` in the result's `content` array.

```json
{
  "content": [
    { "type": "text", "text": "[{\"id\":\"u1\",\"name\":\"Alice\"}]" }
  ],
  "structuredContent": [{ "id": "u1", "name": "Alice" }]
}
```

Clients that do not understand non-object `structuredContent` can fall back to that text block. The same requirement applies when the result is a single string, number, boolean or `null`.